Windsor.ai for Social Media, a connector in the Claude marketplace, offers reports on Instagram and YouTube accounts, among others. An Instagram report can cover followers, reach, views, interactions, Reels average watch time and skip rate. A YouTube report can cover views, watch time, subscribers, traffic sources, search terms, retention and comments. Views appear in the list for both platforms.